**Claude Opus 5 and coding task difficulty**

Claude Opus 5 is strongest on difficult coding tasks. These include multifile features, larger refactors, and end-to-end feature work. The model also performs well on easier jobs such as single-turn edits, but there the difference from prior Claude models is smaller. A developer evaluating Claude Opus 5 through the Claude API should therefore expect a larger gap on a refactor that spans many files than on a one-turn edit.